Luis, a product manager, does not read workflow logs. When a developer hands a multi-step change to an AI assistant on GitHub, he still wants to see how far along the work is without interrupting anyone.

Claude Code Action, which brings Claude Code to GitHub pull requests and issues, includes progress tracking for this. It shows visual progress indicators in the form of checkboxes, and those checkboxes update dynamically as Claude completes tasks. Because the boxes change while the work proceeds, Luis can look at them and see which tasks Claude has completed so far. If he looks again later, the indicators reflect whatever Claude has finished in the meantime.